`GetWorkspace` and `ListWorkspaces` are the two read actions for workspaces in the `aws-external-anthropic` IAM namespace of Claude Platform on AWS. Each authorizes a single route:

```text
GetWorkspace    GET /v1/organizations/workspaces/{id}
ListWorkspaces  GET /v1/organizations/workspaces
```

`GetWorkspace` covers reading one workspace by its ID. `ListWorkspaces` covers the collection and is account-scoped, so the statement that grants it uses `Resource: "*"` and not a workspace ARN.